The `outcome` value on the `git push ref` log line can't serve as proof of a saved push in self-hosted Claude Managed Agents. The server can record `ok` there for a push that the Git host rejected. To confirm an agent's work, open the target branch on the Git host and check that the commits are present before you treat the work as saved.